# Troubleshooting: Create Environment returns 400 or 403

**Applies to:** the Claude API's beta Create Environment endpoint, `POST /v1/environments`, which creates a cloud or self-hosted environment.

**Symptom:** a call to `https://api.anthropic.com/v1/environments` returns an error status in place of HTTP 200 and an environment object.

**First step: read the specific code.** Like every method, this endpoint can return the general HTTP errors of the Claude API. It has three codes of its own as well, and these are found in the response body at `error.details.error_code`. The command below sends a minimal request with the usual headers and prints that field.

```bash
curl -s https://api.anthropic.com/v1/environments \
    -H 'Content-Type: application/json' \
    -H 'anthropic-version: 2026-10-21' \
    -H 'anthropic-beta: managed-agents-2026-04-01' \
    -H "Authorization: Bearer $ANTHROPIC_API_KEY" \
    -d '{"name": "python-data-analysis"}' \
  | jq -r '.error.details.error_code'
```

**If the code is `environment_create_disabled`:** the status is 403, and Anthropic has turned off environment creation for your organization. The restriction covers new environments only. Environments that the organization created earlier keep working.

**If the code is `claude_code_key_creator_not_member` or `organization_on_hold`:** the status is 400 in both cases. The status line cannot tell the two apart, so record the value of `error.details.error_code` when logging or reporting the failure.

**If none of the three codes appears:** treat the response as one of the general HTTP errors, and compare your request with the one above. It sends `Content-Type: application/json`, `anthropic-version: 2026-10-21`, `anthropic-beta: managed-agents-2026-04-01` and `Authorization: Bearer $ANTHROPIC_API_KEY`.

| HTTP status | `error.details.error_code` |
| --- | --- |
| 400 | `claude_code_key_creator_not_member` |
| 400 | `organization_on_hold` |
| 403 | `environment_create_disabled` |